"I'm only wiping the material inside it, the key entry stays," an infrastructure contractor tells the developer of a wine-pairing recommendation app, as though that were gentler than removing the key. The key encrypts the app's Claude data.

With customer-managed encryption keys (CMEK), where the key lives in the customer's key management service (KMS), three actions share one outcome: deleting the key, scheduling it for deletion, and destroying its key material. After any of them, Anthropic can't recover the data the key protects. Anthropic keeps no copy of the key, so it can't undo the action.

If the goal is a temporary cutoff, disabling the key or revoking Anthropic's access fits instead. Re-enabling the key or restoring access brings the protected data back within reach, though requests that failed in between aren't retried and retention periods aren't paused.